The chief operating officer of a furniture retailer is drafting next year's plan and cannot decide what comes first: setting rules for AI, running a trial, or rolling a tool out widely.

Anthropic's Enterprise AI Transformation Guide for Retail, written for organizations planning their 2026 priorities, covers three essential steps:

1. Lay the foundation with stakeholder alignment and governance.
2. Launch carefully selected pilots, starting with lower-risk applications.
3. Scale what works while building organizational capability.

Read against her draft, the list puts agreement among stakeholders and governance at the start. Pilots, which are limited trials, come second, and the first ones should be the lower-risk uses. Wider rollout comes third and applies to what has been shown to work, with the organization building its own capability at the same time.